A developer maintains a recipe-sharing site written in PHP and wants Claude to convert ingredient lists between metric and imperial units. The company's access is through Claude Models on Google Cloud, in the Google managed form. Browsing the Anthropic PHP SDK, she finds two Google-related classes and first reaches for the one with `GoogleCloud` in its name.

For the Google managed offering, the right class is `Anthropic\Vertex\Client`. She creates it with the static method `::fromEnvironment()`:

```php
$client = \Anthropic\Vertex\Client::fromEnvironment();
```

The class she nearly chose, `Anthropic\GoogleCloud\Client`, serves a different offering: Claude Models on Google Cloud (Anthropic managed), and that client is in beta. In the PHP SDK, the `Vertex` namespace corresponds to Google managed access, and the `GoogleCloud` namespace corresponds to Anthropic managed access.